Step 3 of Anthropic's clinical-trial-protocol skill defines error handling for missing prerequisites. Claude shows an error when `step_2_status` indicates that Step 2 is not completed, and another when `waypoints/02_protocol_foundation.md` cannot be found. Both send the user back to Step 2. The missing-file message reads:

```
Error: Protocol foundation file not found.
Expected: waypoints/02_protocol_foundation.md

Please run Step 2 first to create the protocol foundation.
```

If the user declines the intervention details, Step 3 is not completed, and the user can return to it later.